An infrastructure architect at a retailer has services scattered across several environments: some on AWS, some on Google Cloud, a cluster of containers, a few Azure jobs and a set of CI pipelines. Each already has its own way of proving who it is, and she wonders whether they need yet another secret just to reach Claude.

They don't, with Workload Identity Federation (WIF) on the Claude Platform. WIF lets a workload authenticate with the identity it already has. The supported identities include an AWS IAM role, a GCP or Kubernetes service account, an Azure managed identity, a GitHub Actions token, Okta, or another OIDC-compliant provider. In exchange for that identity, the Claude Platform issues a short-lived, scoped credential at request time, so no static Anthropic key is involved.